`ANTHROPIC_AUTH_TOKEN`, when used to authenticate Claude Code with no API key, affects feature-flag fetching if `ANTHROPIC_BASE_URL` also points at a host other than Anthropic's, such as an LLM gateway. In that combination Claude Code has no credential to fetch its feature flags with. Those flags come from Anthropic and turn some features on, so sessions after the first also start without freshly fetched flags, and flag-gated features can remain missing.